Choosing which Claude model answers a request from PHP is done with the `model` named argument of `$client->messages->create()`. The Anthropic SDK for PHP supplies constants for this value, so the argument can be written as `model: Model::CLAUDE_OPUS_5_6`. Those constants are found on `Model` in the `Anthropic\Messages` namespace, whose full name is `Anthropic\Messages\Model`. The import and the constant look like this:

```php
use Anthropic\Messages\Model;

$model = Model::CLAUDE_OPUS_5_6;
```